**An at sign in a URL keeps the server down**

A fintech team sends model traffic through an internal gateway whose address has an `@` in its path, after the hostname. That was fine on self-hosted Claude Managed Agents 0.16.0. During a trial upgrade to 0.20.0, the server would not start.

For upgrades from 0.16.0 or earlier, an `@` following the host blocks startup when it appears in the server's `ANTHROPIC_BASE_URL`, its AWS endpoint, or a credential profile's `base_url`. In those three places, the character gets written as `%40`. A path segment such as `team@prod` becomes `team%40prod`.

An `issuer_url`, the identity issuer's address, is handled differently. An `@` after its host also prevents startup, and the remedy is to ask the identity provider for an address that has no such character. The team checks all four places before retrying.